Literalism in Claude Sonnet 5, meaning that the model takes prompts explicitly and does not infer unstated requests, pays off as precision. Three kinds of work generally go better because of it: API use cases whose prompts have been carefully tuned, structured extraction, and pipelines in which the developer wants predictable behavior. Teams building any of these on the Claude API benefit from a model that sticks to what the prompt says.